The gene expression viewer in Claude Science, used on a computer, presents one set of results in four views. **Heatmap** displays the top genes' levels in each sample and needs the user's counts. **Volcano** plots how much each gene changes against the strength of the evidence, with cutoffs that can be dragged to change which genes pass. **Genes** gives a gene's fold change and adjusted p-value. **Pathways** shows which sets of related genes change together. Searching for a gene follows it from view to view.